`content.write_to_file()` saves a downloaded file to a local path, finishing the Python download of a Claude Managed Agents (beta) session file. The `content` object comes from `client.files.download()`, which takes a file ID from the session-scoped Files API list:

```python
files = client.beta.files.list(
    scope_id="sesn_abc123",
    betas=["managed-agents-2026-04-01"],
)
content = client.files.download(files.data[0].id)
content.write_to_file("output.txt")
```

Here the first file in the list is stored as `output.txt`.